Where the client's timer or `crate::time` can do the job, hand-written code in the Anthropic SDK for Rust should not turn to `tokio::time`, `std::time::Instant` or blocking work. Its futures and streams are expected to be `Send`, and no lock should stay held over an `.await`. A reviewer who finds a breach of these points reports it as "Important", as laid down in the repository-specific rules of REVIEW.md in anthropic-sdk-rust.